# Briefing: the evidence behind Binder Gauntlet's single-GPU start

**Recommendation.** The guide to Binder Gauntlet, the binder-design skill in Anthropic's `anthropics/life-sciences` marketplace for Claude Code, tells new users to begin with one session, one GPU and a fixed time budget. It calls this starting point Route A: Claude Code plus the skill on a GPU machine the user controls. The authors developed and tested the method there.

**Evidence cited.** The guide points to Anthropic's September 2026 research post on biomolecular modeling, which tested this setup. A single Claude model, working without sub-agents, was given:

- one NVIDIA H200
- 24 hours of wall time
- accelerated builds of the tools
- a prompt of about 1,100 words
- a reference sheet for the installed tools

As the guide summarises it, the post reports in silico (computed) binding scores comparable to those of an earlier campaign, which could use sub-agents and about 100 times as many GPU hours.

**Limit of the evidence.** The guide states that these are predictor scores and not laboratory results.

**What a first run costs.** The quickstart run is much shorter than that 24-hour test, at about an hour on one GPU. With `TOOLS.md` (the file describing how to call each tool) filled in, the user opens Claude Code in the working folder, pastes the setup check, fixes whatever it reports, and pastes the design brief. Review happens in `report.md`, `designs.csv` and `dossier.md`.

**How a run documents its own limits.** The validation dossier applies the same screen to known binders and non-binders of the target and profiles each design's developability against reference proteins. Set-aside candidates appear with reasons, and unchecked items are listed. Every number traces to its program before the shortlist reaches those who will express and assay it.